**Getting the initiator's email when the transcript response shows null**

Fetching a remote session's transcript from the Compliance API's messages endpoint never yields the initiator's email address, because that endpoint does no email resolution. A null there says nothing about whether the person is still a member. To obtain the address, call List remote sessions (`GET /v1/compliance/apps/sessions/remote`), which returns metadata for Cowork sessions in Anthropic-managed cloud environments, and read `started_by_user.email_address`. It is filled in as long as the user still belongs to an organization the key may read.